**`DELETE /v1/memory_stores/{memory_store_id}`**

`DELETE /v1/memory_stores/{memory_store_id}` permanently deletes a Claude Managed Agents memory store (beta). All memories in the store go with it, and so do all versions, the immutable records of past changes. The equivalents are `client.beta.memory_stores.delete()` in Python, `client.beta.memoryStores.delete()` in TypeScript, and `ant beta:memory-stores delete` in the CLI. Archiving is a different operation: it only makes the store read-only and stops it from being attached to new sessions.